Grant applications at a small charity are drafted by an agent with subagents for budget and narrative. When the budget subagent goes quiet, the client treats the whole draft as finished and discards the narrative subagent's open requests.

Claude Managed Agents reports idleness at two levels, and the TypeScript reference custom tool loop reads `stop_reason.type` on both:

```typescript
case "session.thread_status_idle":
  if (event.stop_reason.type !== "requires_action") dropThread(event.session_thread_id);
  break;
case "session.thread_status_terminated":
  dropThread(event.session_thread_id);
  break;
case "session.status_idle":
  done = event.stop_reason.type !== "requires_action";
  if (done) calls.clear();
  break;
```

On `session.status_idle`, any reason other than `"requires_action"` ends the turn and clears every tracked call. On the thread event, `dropThread` removes only the calls whose `session_thread_id` matches, and a terminated thread gets the same treatment. Thread handling is needed because when the server closes a subagent's call, the stream may show nothing but the thread's status.